A site reliability lead wants an incident-investigating agent to write reports the way her team does, and she is looking for a worked example of giving an agent house rules. The "Ship Your First Managed Agent" workshop sample, in Anthropic's GitHub repository anthropics/cwc-workshops, has one. It builds an SRE Agent on Claude Managed Agents for a fictional e-commerce on-call dashboard, in four parts. Part 3 adds memory stores, namely team history and the agent's own notebook, so that the agent recognises patterns and follows team conventions.

The file `memory-seed/postmortem-conventions.md` is a seed file holding the fictional team's postmortem conventions. Its five rules cover blameless wording, UTC times, one incident per root cause, action item ownership and priority, and links to earlier incidents. She should note that the workshop sample is not maintained and does not accept contributions.